**Making an animation from a brief in Claude Code**

A written description can become an animation, delivered as a Claude Motion artifact, through the Claude Code bundled skill `/motion`. For example, `/motion an explainer of how our deploy pipeline works` produces a new animated explainer. Three conditions apply: the account must be Team or Enterprise with the Motion template available, Claude Code must be v2.1.323 or newer, and the session must be either an Anthropic-hosted cloud session or a local session in the Desktop app. Terminal sessions and IDE extensions don't offer the skill.